**Minimum payload to create a federation issuer in the Claude API?**

Two fields. `POST /v1/organizations/federation_issuers`, which registers an OIDC issuer for workload identity federation, requires `issuer_url` (the `iss` claim value to match) and `name` (a slug identifier):

```json
{
  "issuer_url": "https://token.actions.githubusercontent.com",
  "name": "github-actions"
}
```

Three more body parameters are optional: `check_jti` for replay protection (default true), `jwks` for how signing keys are obtained (default OIDC discovery), and `max_jwt_lifetime_seconds` for the longest allowed `iat`-to-`exp` spread (default 3600). The `anthropic-version` header is optional as well. Authenticate with an OAuth access token that has the `org:admin` scope, because Admin API keys are not accepted.